Impressions end up deciding the score when a hiring criterion is too vague to verify on a resume. "Strong communicator" shows the problem: it cannot be measured there, so it drifts into rewarding writing polish and, through that, schooling. A checkable replacement reads "Has worked directly with commercial customers on site — scheduling, explaining work, handling complaints." This contrast is how hiring-screener, a skill in Anthropic's Small Business plugin, illustrates its rule that each rubric criterion be checkable against a resume.